The partner-built Zoom plugin in Anthropic's knowledge-work-plugins repository includes a token management example for the Team Chat API, and one of its pitfalls concerns scope changes. Its wording is: "When you change scopes, existing users may need to reauthorize." The warning is conditional. It says reauthorization may be needed for users who had already authorized the app, and it ties that possibility to a change in the app's scopes.